Working out a financial year end from Zoho Books takes two adjustments: the month number is counted from zero, and it gives the start of the year, so the year end is the last day of the preceding month. An index of 3 means April, for example, which puts the year end at 31 March. The value is `fiscal_year_start_month`, which `get_organization` returns alongside `country_code` and `currency_code`, as described by the `smb-onboard` skill in Anthropic's Small Business plugin.